# Questions and answers: session, effort and project variables in Claude Code skills

Claude Code replaces certain variables in a skill's `SKILL.md` content with live values.

**How can a skill tie its output to the session that made it?**
Use `${CLAUDE_SESSION_ID}`, which holds the current session ID. A `session-logger` skill can name its log file with it and pass along the caller's text:

```markdown
Log the following to logs/${CLAUDE_SESSION_ID}.log:

$ARGUMENTS
```

**Can a skill's instructions depend on the effort setting?**
Yes. `${CLAUDE_EFFORT}` gives the active effort level, which is `low`, `medium`, `high`, `xhigh`, or `max`, and the instructions can be adapted to that value.

**How does a personal skill reach a script that lives in the project?**
Through `${CLAUDE_PROJECT_DIR}`, usually the directory where the session started. A reference like `${CLAUDE_PROJECT_DIR}/.claude/hooks/helper.sh` doesn't depend on where the skill is installed.

**Does a backslash keep one of these variables from expanding?**
No. Where a `${CLAUDE_*}` variable applies, Claude Code substitutes it even with a backslash in front. The backslash escape covers only argument placeholders.

**What does the backslash escape, then?**
It produces a literal `$` ahead of a digit, the word `ARGUMENTS`, or a declared argument name. To mention a price of one dollar in prose, write `\$1.00`. Exactly one backslash must sit directly before the token: `\\$1` leaves both backslashes in the text and `$1` still expands to the argument value. Before any other `$`, the backslash is left as it is.